When a protocol message, capability, or other feature is simply part of the Current revision of the Model Context Protocol (MCP) specification, and developers are expected to implement it as its normative requirements say, the feature lifecycle policy calls it Active. No MCP feature is ever in two states at once: anything that is not Active is either Deprecated or Removed.